**A slower first run on a fresh build machine**

Mei maintains a CI pipeline that spins up a clean machine, installs Claude Code and runs `claude -p` to draft release notes. After a version bump, the step took a few seconds longer to get going, and she started hunting for a network problem.

The delay is expected. Claude Code 2.1.325 (November 13, 2026) changed `claude -p` so that, when no account data is cached, it waits for that data before sending its first request. The release noted that a first run in a clean environment can therefore start a few seconds later.

The condition is the missing cache, and Mei's machines begin with nothing cached. If her pipeline has a tight timeout around that first call, she should leave room for the extra seconds.